Three checks cover a Managed Agents design headed for Anthropic's AWS-billed service. Will a session go more than 6 hours without user events? It will need reauthentication, which any user-role event satisfies. Does a session on a self-hosted environment need a memory store? That is rejected at session create. Do self-hosted workers use Console-generated environment keys? The AWS endpoint doesn't accept them. Beyond these and any per-feature exceptions to first-party parity, first-party guidance applies, and Amazon Bedrock's feature-availability limits play no part. The service is Claude Platform on AWS.